Full meeting control through a bot that shows up as a participant in a Zoom meeting calls for a Meeting SDK Bot (Linux), according to the RTMS bot guide in the partner-built Zoom plugin from Anthropic's knowledge-work-plugins repository. When the job is only to observe or transcribe without interacting, to run invisibly, to handle external meetings with permission, or to keep resource usage minimal, that same guide recommends an RTMS bot, built on Real-Time Media Streams.